**Faster file searches in a huge repository**

*Our repo is enormous. When Claude Code looks for files by pattern, does it help if the pattern includes a directory name?*

Yes, starting with Claude Code 2.1.336 (December 3, 2026). That release sped up Glob, the tool that finds files matching a path pattern, in large repositories. When the pattern names a folder, Glob confines the search to that folder.

Take this pattern:

```
src/**/*.ts
```

Because it names `src`, only the `src` folder is searched, and the rest of the repository is left out. If the files that you care about all live under one directory, tell Claude which one so that the pattern can name it. You can confirm your version with `claude --version`.